**Platform ZDR terms with more than one organization**

The **Platform Zero Data Retention terms** are accepted organization by organization when your company offers zero data retention (ZDR) to its customers from several organizations on Claude Platform. Linked organizations are the exception to accepting in each. Links also carry a risk: acceptance in one linked organization can switch on ZDR in the others too. Separate eligible traffic from other traffic in every one of the organizations before anyone accepts.